# Troubleshooting the Claude Approvals check

These entries trace what you see on a pull request back to rules in the Claude Approvals policy file, `.claude/approvals.yml`.

## The check fails with "Results are older than the policy allows"

A verdict sets `max_age`, and the evaluation's results have outlived it. Valid values run from `1m` to `83d` and consist of a whole number and a unit of `s`, `m`, `h`, or `d`, such as `max_age: 12h`.

## The check passed but Claude didn't approve

Claude can post an approving review only when each applicable rule has `claude: approves` and all changed files are covered. One applicable rule with `claude: comments` makes Claude withhold approval. Only an enforced rule applies to or covers a file.

## The check fails and the rule lists no seats

Look for `claude: blocks`. That value fails the check and is written without `seats`.

## The check stays in progress

An override, an entry that changes its rule's verdict under a condition, may be reading a classifier such as `claude/code_review` that is still running. The check normally waits. Finishing early is possible once the approvals satisfy all verdicts the rule could still choose, except when the classifier's `tools` list `reviewers`. If the repository has a policy file in a subdirectory, list that kind of classifier only under `advisory`.

## An old answer still counts after a rerun

When you rerun a single classifier, its previous answer can count until the new one comes in.

## An override was skipped

The classifier's run may have ended with no answer. Approvals then reads no further than that override and falls back to the rule's verdict, which is why the rule should hold the strict one. To handle the case, test for `= error` or `= incomplete` in an override above those that read the answer. The pull request's author can force both results, even following an answer such as `fail`.